When the Anthropic Terraform provider adds a user to a Workspace, the new member receives one of four roles: "workspace_user", "workspace_restricted_developer", "workspace_developer" or "workspace_admin". A fifth name, `workspace_billing`, is explicitly excluded and cannot be assigned this way. The chosen role is written as a string in `workspace_role`, an argument that the `anthropic_workspace_member` resource requires.

```terraform
resource "anthropic_workspace_member" "example_workspace_member" {
  workspace_id   = anthropic_workspace.example_workspace.id
  user_id        = "user_01WxYzAbCdEfGhJkMnPqRsTu"
  workspace_role = "workspace_developer"
}
```